**Showing editors exactly what the agent changed**

Ingrid runs a technical-writing team whose style-fixing agent uses the TypeScript Agent SDK. To show reviewers a before-and-after view, her developer snapshots every file ahead of each change and compares the copies afterward.

The `Edit` tool makes the snapshots unnecessary, because it returns a `FileEditOutput` with the structured diff of the edit. It includes `filePath`, `oldString`, `newString`, `userModified`, `replaceAll` and `originalFile`, which is a string or null. `structuredPatch` is an array of hunks, or blocks of changed lines, each with `oldStart`, `oldLines`, `newStart`, `newLines` and `lines`. An optional `gitDiff` adds a `status` of `modified` or `added`, counts in `additions`, `deletions` and `changes`, and the `patch` text. Because `gitDiff` can be absent, the code guards it.

```typescript
import type { FileEditOutput } from "@anthropic-ai/claude-agent-sdk/sdk-tools";

function render(out: FileEditOutput) {
  for (const h of out.structuredPatch) console.log(h.newStart, h.lines.join("\n"));
  if (out.gitDiff) console.log(out.gitDiff.additions, out.gitDiff.deletions);
}
```